`aws_region:` and `workspace_id:` are the keyword arguments of `Anthropic::AWSClient.new`, the Ruby constructor for Claude Platform on AWS, which Anthropic operates through AWS infrastructure. Both can be omitted when `AWS_REGION` and `ANTHROPIC_AWS_WORKSPACE_ID` are set in the environment. The class becomes usable after `gem install anthropic aws-sdk-core`. Capitalization matters: `AWS` is written in capitals, and `AwsClient` raises a `NameError`.

```ruby
client = Anthropic::AWSClient.new(aws_region: "...", workspace_id: "...")
```